**`view_task`, `complete_task` and `delete_task` in task-manager-sample**

`view_task`, `complete_task` and `delete_task` are the prefixes of `actionItem.value` that Zoom's task-manager-sample tests in the Team Chat `interactive_message_actions` event. They select the read, update and delete operations: `db.getTask`, `db.updateTaskStatus(taskId, 'completed')` and `db.deleteTask` respectively. All three branches obtain the task ID with `actionItem.value.split('_')[2]`. The update branch, from the Zoom plugin's Team Chat samples reference, looks like this:

```javascript
case 'interactive_message_actions': {
  if (actionItem.value.startsWith('complete_task')) {
    const taskId = actionItem.value.split('_')[2];
    await db.updateTaskStatus(taskId, 'completed');
    await sendStatusUpdate(toJid, accountId, taskId);
  }
}
```